**How to start a Zoom meeting as host from an Android app**

These steps follow the "Android Join/Start Pattern", an example document in the Meeting SDK skill of the partner-built Zoom plugin, which is part of Anthropic's `knowledge-work-plugins` GitHub repository. The document covers the attendee's join flow, the host's start flow and a list of guardrails. This guide takes the host's side.

**Step 1: Prepare the host credentials on the backend.** The backend resolves two items. One is the host token, called `ZAK`. The other is a role-aware signature, meaning a signature that takes the user's role into account.

**Step 2: Run the start flow in the app.** The Android app executes the start flow. While doing so, it validates host privilege errors explicitly, so these errors get a deliberate check of their own in the app's code.

**Step 3: Apply host-only features conditionally.** Some features belong to the host alone. The pattern gives recording and management controls as its examples and has the app apply them conditionally, not in every case.

**Throughout: handle callbacks without blocking the interface.** A callback is code that the SDK invokes to report a result or an event to the app. The pattern's guardrail on this subject reads: "Treat SDK callback thread behavior as asynchronous; avoid UI blocking." In practice, the app's host code should assume that SDK callbacks arrive asynchronously, and it should not hold up the user interface while it waits for them or handles them.